A head of analytics at a furniture retailer keeps watching Claude write reasonable SQL that misses what her team knows from years on the job: which orders count, what a "member" is, how margin is figured. She wants that unwritten knowledge captured somewhere Claude can use it.

The data-context-extractor skill addresses this need. It ships in the Data Analyst plugin in Anthropic's anthropics/knowledge-work-plugins GitHub repository. It is a meta-skill, meaning a skill that produces other skills: it draws company-specific "tribal knowledge" out of analysts and turns it into a tailored data analysis skill. Its intended users are data analysts who want Claude to understand their company's data warehouse, terminology, metric definitions and common query patterns. She can install the plugin with:

```
claude plugin marketplace add anthropics/knowledge-work-plugins
claude plugin install data@knowledge-work-plugins
```